`new Anthropic()` with no arguments is enough for OpenTelemetry tracing in the Anthropic TypeScript SDK, provided that the global tracer provider, context manager and propagator have been registered first. The client needs no tracing option. After that registration, a call such as `client.messages.create(...)` produces a span.

```typescript
import Anthropic from "@anthropic-ai/sdk";

// Global tracer provider, context manager and propagator are already registered.
const client = new Anthropic();
const message = await client.messages.create({
  model: "claude-opus-5-6",
  max_tokens: 1024,
  messages: [{ role: "user", content: "Hello, Claude" }],
});
```